**Q: When I request a date range of connector usage, is every number simply the daily values added up?**

No. In rollup mode, which `starting_date` enables on the Claude API's beta Get Connector Usage endpoint (`GET /v1/organizations/analytics/connectors`, Claude Enterprise plan, `read:analytics` key), addable counters are summed across days. A distinct count is never summed where summing could double-count. Depending on the field, its range value is one of these:

- recomputed exactly over the window
- approximate, with typical error under 2%
- null
- an exact per-day sum, for creation-event counts, whose per-day values cannot overlap

Each field's own description states which applies. `distinct_user_count`, for example, is recomputed as an exact distinct count over the window, so someone who used a connector on several days counts once.